# Code review: networking for an agent that reads outside repositories

A teammate proposed this Python SDK environment for a Claude Managed Agents (beta) agent. The agent reads repository files written by other people, calls `www.example.com`, and declares an MCP server at `mcp.example.org`. The environment is the sandbox configuration that its sessions will run under.

```python
environment = client.beta.environments.create(
    name="repo-reader",
    config={
        "type": "cloud",
        "networking": {
            "type": "limited",
            "allowed_hosts": ["example.com"],
            "allow_package_managers": True,
        },
    },
)
```

**The host entry misses its target.** A bare hostname matches only itself, so `example.com` will not let the sandbox reach `www.example.com`. Name that host directly. `*.example.com` would also match, but it admits every subdomain, and it excludes `example.com`.

**Sessions will not start.** With `allow_mcp_servers` at `false`, an MCP server whose host is missing from `allowed_hosts` makes session creation return a 400 error. The same holds for servers declared by an agent that this one can delegate to. Either list `mcp.example.org` or set `allow_mcp_servers` to `true`.

**The package switch is unnecessary.** This config has no `packages`, yet it opens public registries and code hosts. Access is granted per host rather than per operation, so uploads such as `git push` or package publishing can go through with any credential the command supplies. Only Go's module services, such as `proxy.golang.org`, are held to some `GET` and `HEAD` requests. A prompt injection, meaning instructions planted in repository files, fetched pages or third-party tool output, could use an allowed host to copy files out. Leave the switch `false`, and set the `bash` tool's permission policy to `always_ask` or `auto`.

```python
"networking": {
    "type": "limited",
    "allowed_hosts": ["www.example.com", "mcp.example.org"],
},
```